When a newly shipped prompt turns out to be a regression, a Claude Managed Agents user can roll back by pinning sessions to the earlier version on `sessions.create`. One tutorial in anthropics/claude-cookbooks plays this out: v1 is created and evaluated against a labelled test set, v2 ships, the regression is detected, and sessions return to version 1. It also treats `agents.update` and the question of where the review gate goes when prompts are versioned server-side and are not code. The notebook is named `CMA_prompt_versioning_and_rollback.ipynb`.